**`HookMatcher` with `on_failure="block"` for Bash (Python)**

In the Python Claude Agent SDK, v0.2.177 or later, a `HookMatcher` registered under `PreToolUse` can block a Bash call whenever its callback fails. The `matcher` selects the Bash tool, `hooks` lists your callback (here `check_policy`, a policy check you write), and `on_failure="block"` turns a failure into a block. The TypeScript SDK, from v0.3.317, spells the same option `onFailure`.

```python
options = ClaudeAgentOptions(
    hooks={
        "PreToolUse": [
            HookMatcher(matcher="Bash", hooks=[check_policy], on_failure="block")
        ]
    }
)
```